**Q: Hi! We use Bedrock and I'm filling in the configuration for Claude Desktop on 3P. What are the region, profile and token settings called?**

They all begin with `inferenceBedrock`. Claude Desktop on 3P (third-party) includes these Bedrock keys, listed with their names in the app:

- `inferenceBedrockRegion`: AWS region
- `inferenceBedrockBaseUrl`: Bedrock base URL
- `inferenceBedrockServiceTier`: Bedrock service tier
- `inferenceBedrockBearerToken`: AWS bearer token
- `inferenceBedrockProfile`: AWS profile name
- `inferenceBedrockAwsDir`: AWS config directory
- `inferenceBedrockAwsCliPath`: AWS CLI path

All seven are in the Connection category. Six have the Admin Console badge, meaning that they also work with an Admin Console deployment, while `inferenceBedrockBearerToken` has no such badge.